`last_request()` is a method of `MockHttpClient`, the mock client that the Anthropic Rust SDK (beta) adds with the `test-util` Cargo feature. The mock records the requests it receives, and this method returns the latest one. Calling `json()` on the result gives the request's JSON, which a test can index by field name. With `api` as the mock, after a Messages call whose params set `max_tokens` to 1024, this assertion passes:

```rust
assert_eq!(api.last_request().json()["max_tokens"], 1024);
```